To show an AI model what good work looks like without writing out every standard, a user can hand over two versions of the same report, an early draft and the finished one. The differences between the two reveal the user's standards. Anthropic gives this as an example of the concrete material worth sharing with Claude Fable 5 in Claude Cowork, since it says the model consults shared context both to resolve decisions that arise mid-task and to check its own output along the way.